The `signature` in the Zoom plugin's low-level RTMS connection example (Anthropic's knowledge-work-plugins repository) is an HMAC-SHA256 digest in hex. Its key is the `ZOOM_CLIENT_SECRET` environment variable, and its message is three values joined by commas:

```javascript
const signature = crypto
  .createHmac('sha256', process.env.ZOOM_CLIENT_SECRET)
  .update(`${process.env.ZOOM_CLIENT_ID},${idValue},${rtms_stream_id}`)
  .digest('hex');
```

Here `idValue` is the meeting UUID or Video SDK session ID, and `rtms_stream_id` comes from the webhook payload.